Claude Code's execution environments, meaning the machines where Claude edits files and runs commands, number four: Local, Cloud, SSH, and Remote Control. They differ in where code executes. Local uses the user's own machine. Cloud uses Anthropic-managed VMs or self-hosted environments operated by the user's organization. SSH uses a remote machine reachable by SSH login. Remote Control uses the user's own machine but is driven from a browser.